**Is the `while let` loop mandatory when streaming Claude in Rust?**

*Every sample I've copied iterates over events. I'm translating whole manuals to disk and only care about the end result.*

No, the loop is optional. In the Anthropic Rust SDK, which is in beta, `accumulate()` sits between `create_stream(params)` and `.await`. With it, the stream builds the message in addition to returning events. If the events don't interest you, call `final_message()` immediately:

```rust
let params = MessageCreateParams::builder()
    .model(Model::ClaudeOpus5_6)
    .max_tokens(64_000)
    .messages([question])
    .build();
let stream = client.messages().create_stream(params).accumulate().await?;
let message = stream.final_message().await?;
```

Keep `create_stream()` for a job like yours, because the SDK returns an error when a reply with a large `max_tokens` value isn't streamed.